When people on a single email domain need to sign in to Claude through different identity providers, a parent owner or admin can route that domain to several providers and decide who sees each one at sign-in. Claude centralized management, in beta on Enterprise plans, calls this split domains. A related control lets one parent organization hold several SSO and SCIM configurations and send each domain to one or more of them, and its name is multiple identity providers.